An API key can manage admins through the Admin API only after an admin of the Claude Console organization turns on the exception for API keys, the setting named **Allow API keys to perform sensitive actions**. Managing admins covers inviting an admin, giving a member the admin role, and changing or removing an admin. Personal keys and service account keys face an additional requirement: the account linked to the key must itself be an admin.